Dario works nights as a paramedic and trades crypto derivatives on Hyperliquid in his free time. He has a notebook of trading ideas and wants to turn them into fixed rules and test them, preferably from inside Claude, which he already uses.

Keel is a plugin in the Claude marketplace made for this job, listed at claude.com/marketplace/plugins/keel under the line "Build & backtest Hyperliquid strategies." Its listing says that Keel turns a user's ideas into systematic strategies for Hyperliquid crypto perpetual futures, known as perps. A systematic strategy follows defined rules, and a backtest runs those rules over past market data.

To begin, Dario opens the Keel listing and uses its "Add to Claude" link. Once Keel is connected, he can describe a notebook idea to Claude and have it built and backtested. The listing warns that backtest results do not predict future returns.